`boto3>=1.28.59` is the pip requirement for calling Claude on Amazon Bedrock from Python with Boto3, an AWS SDK:

```bash
pip install "boto3>=1.28.59"
```

Boto3 can be used directly, with no Anthropic package involved. It is one of two routes to Claude on Bedrock's `bedrock-runtime` endpoint, the other being Anthropic's client SDKs, which support Bedrock. With either route, a call through Bedrock is slightly different from a call made straight to the Claude API.